Three meeting statuses trigger callbacks in the Zoom plugin's Linux example for the Zoom Meeting SDK. `MEETING_STATUS_CONNECTING` runs `onMeetingJoined`, `MEETING_STATUS_INMEETING` runs `onInMeetingCallback`, and `MEETING_STATUS_ENDED` runs `onMeetingEnded`. The dispatch happens in `onMeetingStatusChanged(MeetingStatus status, int iResult)`, a method of `IMeetingServiceEvent` from `meeting_service_interface.h`. The function pointers arrive through this constructor:

```cpp
MeetingServiceEventListener(
    void (*onJoined)(),
    void (*onEnded)(), 
    void (*onInMeeting)()
) : onMeetingJoined(onJoined), 
    onMeetingEnded(onEnded),
    onInMeetingCallback(onInMeeting) {}
```

The partner-built plugin in anthropics/knowledge-work-plugins calls the class `MeetingServiceEventListener`.